**`plugins.update` and a version waiting on its content scan**

`client.organization.plugins.update`, the Python SDK form of `POST /v1/organizations/plugins/{plugin_id}` in the Claude Enterprise Plugins API, ends any wait on the plugin whenever it succeeds. If a version was waiting for its content scan at that moment, it is not deleted and remains stored. What it loses is its pending route to members: from then on it is served only if someone chooses it.